**Advertised Extensions in the MCP Inspector**

**Advertised Extensions**, found in the Server Settings of the MCP Inspector web client, determines which extensions the Inspector declares in `capabilities.extensions` when it connects. It serves as a debugging knob, because a server may legitimately change what it registers based on what the client advertises. The fixture `test-servers/configs/advertised-extensions-http.json` demonstrates the effect: uncheck the Tasks extension, reconnect, and a tool disappears.